Dana heads a security department with six small groups and wants to know which of them to point toward an introductory session on AI-assisted security work. None of her staff has used Claude for this kind of job.

"Claude for Security Leaders: Cyber 101 Virtual Workshop with Tenex," from Anthropic and its partner Tenex, is meant for security leaders and practitioners who are new to using Claude for security work. Its intended audience includes these areas:

- Security operations and incident response
- Application and product security
- Cloud and infrastructure security
- Identity and access management
- Vulnerability management
- Governance, risk and compliance

Since practitioners are named alongside leaders, Dana can send the session to her group managers and to the analysts and engineers who report to them.